**Is there any way to look things up in Infobip's docs without leaving Claude?**

Yes. The Claude marketplace lists a plugin called Infobip Documentation, and its purpose is to let you search and browse Infobip docs from Claude. The listing is at claude.com/marketplace/plugins/infobip-documentation, and it carries an "Add to Claude" link, which opens in a new tab. The one-line summary on that page reads "Search and browse Infobip docs from Claude." Both ways of working are named there, so the plugin is meant for searching for a specific item as well as for browsing through the documentation.